**Finding your way around Smartsheet from Claude**

To locate content in Smartsheet, move through workspaces and folders, or set up a new workspace, Claude can draw on five named tools:

```
search
list_workspaces
browse_workspace
browse_folder
create_workspace
```

The first one searches, the next three list workspaces and browse a workspace or a folder, and the last creates a workspace. All five belong to the tool list of the Smartsheet connector in the Claude marketplace.